**Domain differences in prompting the advisor tool**

The advisor tool (`advisor_20260301`, beta on the Claude API) lets an executor model consult a higher-intelligence advisor model, and it comes with a built-in description. That description nudges the executor toward calling near the start of complex tasks and when it runs into difficulty. For research tasks this default is typically enough. Some other domains, coding in particular, need more: without steering in the system prompt, the executor tends to call the advisor less often than is useful.